**`Edit(src/**)` matches differently by rule type in Claude Code**

`Edit(src/**)` is a relative pattern with one directory before `/**`, and Claude Code matches that shape deeper in deny and ask rules than in allow rules. As an allow rule, it covers only `<cwd>/src` and the files under it, so `src/app.ts` matches and `vendor/pkg/src/lib.js` doesn't. As a deny or ask rule, it covers a directory named `src` at any depth under the current directory, so both files match.

```json
{
  "permissions": {
    "deny": [
      "Edit(src/**)"
    ]
  }
}
```